**Q: I'm new to thinking in the Claude API. The thinking blocks come with a signature. What is it for, and do I need to care?**

It is a cryptographic signature, and the Claude API uses it to verify that a thinking block is authentic. A thinking block is the part of Claude's output that holds its reasoning for the turn.

You need to care when you combine thinking with tool use. After Claude requests a tool and you run it, you post the tool result along with the thinking block that accompanied that request. Send that block whole and unmodified, and keep its signature with it, since the signature is what the API uses for verification.